The `daily-production-report` floor schematic, part of the Claude for Manufacturing plugin, does not clamp availability at 100%. A value above 100% is printed in the machine's cell as it is, while the fill colour follows OEE (overall equipment effectiveness). The schematic also marks provisional matches: a machine whose figures rest on an unapproved normalization is labelled "provisional", the same marking that the report's tables use.